**Is a Managed Agents budget of "2500" really $2,500?**

*Saw `"amount": "2500"` with currency USD on a deployment and nearly fell off my chair.*

It means $25. In the Claude API's Managed Agents beta, a budget's amount is counted in cents and written as a string. The Create Deployment response (`POST /v1/deployments`) shows it in this shape:

```json
"budget": {
  "type": "limit",
  "max_list_cost": {"amount": "2500", "currency": "USD"}
}
```

Divide by 100 to get dollars: `"2500"` is $25, and `"500"` would be $5. Parse the string before doing arithmetic on it. The budget is a spend ceiling stamped onto each session that the deployment creates, and the field is absent when no budget has been set.